The option design rules in the `CLAUDE.md` of `anthropic-sdk-typescript` begin with "There is one way to do each thing," meaning contributors don't add a second option or function that does what an existing one already does. An option's name can't change after release, so it gets reviewed before the helper (hand-written public code built on the generated client) ships. When two settings can contradict each other, the contributor looks for a single setting with more values that removes the contradictory state.